**Q: I assume I have to put `webhooks-2026-10-07` into `betas` myself, or the Anthropic Terraform provider's webhooks data source won't send the beta header. Correct?**

No, you don't have to add it. The `anthropic_beta_organization_webhooks` data source, which lists webhook endpoints in the Anthropic Terraform provider (`anthropics/anthropic`, in public beta), always sends `webhooks-2026-10-07` in the `anthropic-beta` header.

The optional `betas` argument, a List of String, is for further values. Whatever you list there goes into the `anthropic-beta` header in addition to `webhooks-2026-10-07` and in addition to the `betas` set on the provider itself. The header can therefore draw on three places: the value that is always sent, the provider's `betas`, and the data source's `betas`.